The `/cold-start-interview` skill sets up the Corporate Counsel Plugin (corporate-legal) in Anthropic's anthropics/claude-for-legal GitHub repository. It tells Claude to ask about the user's practice setting, such as in-house or solo, a single time and early in the interview. The early placement lets Part 1, the company profile, and each module's escalation question branch correctly. Claude records the answer on a `**Practice setting:**` line under `## Company profile` in the plugin config, `~/.claude/plugins/config/claude-for-legal/corporate-legal/CLAUDE.md`.